A mobile developer is making a phone app for yoga instructors who teach over Zoom. The sign-in examples she has seen save a random value on the server, but her app has no server-side session to put it in.

For mobile apps without server-side sessions, the OAuth guide in the partner-built Zoom plugin (Anthropic's knowledge-work-plugins repository) keeps the `state` value in secure storage instead. `state` is the random value that protects the OAuth flow from CSRF (Cross-Site Request Forgery). The app saves it under the key `oauth_state`, reads it back in the callback, and throws a "CSRF detected" error if it differs from the received state. It then removes the stored value.

```javascript
const state = generateRandomString();
await SecureStore.setItemAsync('oauth_state', state);

const storedState = await SecureStore.getItemAsync('oauth_state');
if (receivedState !== storedState) {
  throw new Error('CSRF detected');
}

await SecureStore.deleteItemAsync('oauth_state');
```